**Q: Checking my understanding of the review case filter in Claude's beta Compliance API: "open" is basically the cases where Anthropic still expects to hear back?**

Yes. In the Claude platform's beta Compliance API, `BetaComplianceReviewCaseStatusFilter` is the review case status to filter by, and both of its values are defined in terms of whether Anthropic is waiting:

- `"open"` selects cases that Anthropic is waiting for a response to.
- `"closed"` selects cases that Anthropic has stopped waiting on.

If `status` is not set when you call `GET /v1/compliance/review/cases`, the List Review Cases endpoint, you get both groups in the results.